A junior developer building a video usage report for a language school worries about two calendar details: months have different lengths, and in January the "last month" comparison belongs to a different year.

The `getUsageDashboard()` example in the Zoom plugin's minutes-calculation guide, in the anthropics/knowledge-work-plugins repository, handles both:

```javascript
const now = new Date();
const year = now.getFullYear();
const month = now.getMonth() + 1;
const daysInMonth = new Date(year, month, 0).getDate();

const prevMonth = month === 1 ? 12 : month - 1;
const prevYear = month === 1 ? year - 1 : year;
```

Adding 1 to `now.getMonth()` gives a 1-based month, so January is 1. The expression `new Date(year, month, 0).getDate()` gives the number of days in that month, which the usage projection needs. When the month is 1, the previous month becomes 12 and the year rolls back by one, so January is compared with the prior December.